"Summarize with Claude" is an example name for a shortcut that summarizes text using the "Ask Claude" action from Claude for iOS, on iOS 18 and above. To build it:

1. Open the Shortcuts app and tap "+".
2. Add the "Share" action and select an input type.
3. Add the "Ask Claude" action with a prompt like "Please summarize the following text: [Shortcut Input]".
4. Name the shortcut.
5. Optionally, add it to the Share Sheet.

Afterward, select text anywhere in iOS, tap Share, and choose the shortcut. Messages sent through "Ask Claude" count toward the overall usage limit.